**Claude must be able to call the tool behind a listed MCP App**

An MCP App reaches the Artifacts page in Claude only if Claude can call the tool that was marked as its global entry point, the mark that lets people open the app without asking. A developer who has added that mark and still sees no app should look at the tool's visibility in the `tools/list` result. The setting is `_meta.ui.visibility`, and it passes in two cases: when it is absent, as below, or when it includes `model`.

```json
"ui": { "resourceUri": "ui://example/home" }
```